`WriteSlabAndMedia` and `EncryptThroughS3` are the only two statements in `anthropic-ingest`, the policy on the ingest role of a customer-held Amazon S3 bucket created by the Enterprise Frontier Safeguards (EFS) Terraform file. The first covers `slab/`, `media/`, `safeguards-data/slab/` and `safeguards-data/media/` with three actions:

```hcl
Action = ["s3:PutObject", "s3:AbortMultipartUpload", "s3:ListMultipartUploadParts"]
```

The second allows `kms:GenerateDataKey` and `kms:Decrypt` on the bucket's KMS key, with a `kms:ViaService` condition that confines key use to calls made through S3.